To learn how large a follow-up request will be after Claude has already replied with reasoning, put the earlier reply in the message list as an assistant turn. In Python, that turn lists its thinking block first and its text block second:

```python
messages = [
    {"role": "user", "content": "Are there an infinite number of prime numbers such that n mod 4 == 3?"},
    {"role": "assistant", "content": [
        {"type": "thinking", "thinking": "...", "signature": "..."},
        {"type": "text", "text": "..."},
    ]},
    {"role": "user", "content": "Can you write a formal proof?"},
]

response = anthropic.Anthropic().messages.count_tokens(
    model="claude-opus-5-6",
    thinking={"type": "adaptive"},
    messages=messages,
)
```

The ellipses stand for the real values. A single total comes back, shaped like `{ "input_tokens": 88 }`. The method doing the work is `messages.count_tokens`, Claude's token counting endpoint.